Spectrophotometry results laid out as a flat table begin with `sample_id`, `wavelength_nm`, `absorbance` and `pathlength_cm`. Next come `concentration` and `concentration_unit`, followed by the two ratio columns `a260_a280_ratio` and `a260_a230_ratio`. The last three are `analyst`, `measurement_datetime` and `instrument_serial_number`. That sequence of eleven headers is the standard spectrophotometry set given for converting hierarchical ASM JSON to CSV in the flattening guide of the instrument-data-to-allotrope skill, which Anthropic publishes within its Bio-Research plugin.